# Troubleshooting Claude Desktop policy keys

This entry covers managed computers on Team and Enterprise plans.

**The in-app extension allowlist isn't taking effect.** Enterprise policy at the user-machine level overrides the allowlist. Check that `isDesktopExtensionEnabled` and `isDesktopExtensionDirectoryEnabled` are not "false"; the allowlist depends on that to populate the available registry.

**Extensions or local MCP servers are unavailable.** Three Booleans are involved: `isDesktopExtensionEnabled` for extensions, `isDesktopExtensionDirectoryEnabled` for the extension directory, and `isLocalDevMcpEnabled` for local MCP servers. All three default to true, so look for a false value. On Enterprise, check Organization settings (beta) as well, where these controls are also available.

**Connector sign-ins finish in the browser unexpectedly.** Inspect `disableConnectorSignInInApp`. True sends the end of the sign-in to the browser, and a misspelled value counts as true. With false, the default, the app can finish it.

**`disableConnectorSignInInApp` seems to do nothing.** Confirm version 2.26454.0 or later, and quit and reopen Claude Desktop. If your policy template lacks the key, add it by hand. The key also doesn't cover sign-ins that a local Code session or Cowork task runs for its own MCP server.

**The effort level resets in every Claude Code session.** That is how `effortLevel` works. The managed value (low, medium, high, xhigh or max) applies fresh at each session start, regardless of an earlier choice in the picker.

**`effortLevel` is ignored.** The string defaults to null, requires version 1.25927.0 or later, and doesn't apply to Cowork sessions.